**Why check my eval first? I just want to know which Claude prompt scores higher.**

The scores are only as trustworthy as the eval that produces them. An eval (a set of test cases, a runner that sends them to the model, and a grader that scores the outputs) should be checked for soundness before you rely on it to say which model, prompt or configuration is better. A broken eval still produces numbers, they look confident, and they point in the wrong direction. If you compare two prompts for a Claude API application on such an eval, you can pick the worse one and have a precise-looking score that appears to back the choice.